**Q: Is the default prompt in the Agent SDK workshop's account-intelligence breakout just a bare "summarize this account" placeholder?**

No. The starting `SYSTEM_PROMPT` in the breakout's `config.py` is already a dig-deeper prompt, one that pushes the agent past the account record. In Anthropic's Agent SDK workshop (anthropics/agent-sdk-workshop), it includes these instructions:

- "Review interaction history — support tickets, QBR notes, recent touchpoints"
- "Check the sales playbooks for relevant signals — churn risks, upsell triggers"
- "Don't just summarize the data — interpret it."

QBR stands for quarterly business review. With this starting prompt, the agent should flag the executive sponsor's departure at account A-2201. Stripping the prompt down to "summarize the account" should demonstrate the miss.